A fitness app's operations tool loops over Claude's Slack configurations and prints "update failed" whenever one won't accept a change. The developer wants messages that tell colleagues why.

Those configurations are Claude Tag Bundles, and three kinds resist changes through the Claude Tag API (beta, Claude Enterprise only). A Bundle's contents are its instructions, repositories, plugins, credentials, and domain entries.

| Kind of Bundle | Response |
| --- | --- |
| On-call Bundle, attached by claude.ai in an on-call setup | `400` `bundle_on_call` when changing contents |
| Bundle with an unsupported attachment, such as to a project | `400` `bundle_attachment_not_supported`, except for deleting credentials |
| Bundle that Claude Tag manages for itself | `404` on any request |

The tool can map the two codes to specific messages and note that a `404` might mean a managed Bundle. Each message can direct the reader to claude.ai, where organization owners and Claude Tag admins edit Bundles.